Getting a host web app out of view once a Zoom Meeting SDK Client View meeting begins takes two CSS rules, one that removes the app from display and one that sets a black background:

```css
body.meeting-active .your-app { display: none !important; }
body.meeting-active { background: #000 !important; }
```

Both depend on the `meeting-active` class being on `body`. They appear as "Hide your app when meeting starts" among the Client View CSS fixes in the Meeting SDK troubleshooting guide of the partner-built Zoom plugin for Claude.